A new hire at a game studio, Tomás, has been told that his Claude Code prompts "go through the company first." He wants to know what happens between pressing Enter and getting an answer, and where a spending limit could stop him.

His studio runs a gateway, which is a proxy placed between Claude Code and the model provider. Every model request follows the same path:

1. Claude Code sends the request to the gateway.
2. The gateway authenticates Tomás as the developer making it.
3. It applies the access and budget rules that the studio's administrators configured.
4. It forwards the request to the provider, using the organization's credential.

Any spending limit is therefore checked in the third step, before the request reaches the provider, and the credential presented to the provider belongs to the studio, not to Tomás.